**Switching on `fallbacks`: the field and the beta**

The `fallbacks` field is the request-level switch for server-side fallback, a beta feature in which the Claude Messages API reruns a refused request on another model. The field travels with a beta identifier, `server-side-fallback-2026-07-01`, which has to be sent on each request. Python SDK code makes the call through the beta namespace:

```python
client = anthropic.Anthropic()

response = client.beta.messages.create(
    model="claude-opus-5-6",
    max_tokens=1024,
    fallbacks="default",
    messages=[{"role": "user", "content": "Summarize common memory-safety bugs in C."}],
    betas=["server-side-fallback-2026-07-01"],
)
```